**Questions and Answers: Structured Capture in `matter-update`**

*What is the skill trying to achieve?*
The `matter-update` skill, found in the litigation-legal plugin of anthropics/claude-for-legal, starts from the premise that a portfolio of litigation matters remains useful only while it is current. Its aim is an update that costs little effort, put at two minutes of structured capture with no freeform drift.

*Must every event fit a fixed category?*
No. The skill tells Claude to offer seven types: Procedural, Discovery, Substantive, Strategy, Risk re-assessment, Stakeholder and Administrative. A freeform type is available when none of the seven suits the event.

*Can an earlier event be recorded?*
Yes. Today's date is the default, and an override is accepted. The skill's own example is an event from last week.

*How long is the summary?*
It runs to one paragraph of narrative, covering what happened, what it means and any immediate implication.

*Which fields in the matter log can be reviewed?*
There are nine. For `status`, the question is whether the stage has shifted, as from pleadings to fact discovery, and `stage` takes a substage update. The `risk` field may need reassessment. `materiality` may change because new facts might trigger a reserve or disclosure. `exposure_range` is revised on new information, and `next_deadline` takes any new upcoming date. `outside_counsel` records a change of counsel, and `internal_owners` records anyone added or removed. `legal_hold` notes whether the hold was refreshed, expanded or released.

*Is the user asked about all nine every time?*
No. The instruction to Claude reads: "Only prompt for fields likely affected by the event type."